A bakery wholesaler's ordering app tries `block.file_id` on every top-level block of Claude's reply, hoping to find the price-list spreadsheet, and comes up empty. The identifier sits further down.

Files generated by an Agent Skill are three levels deep in a Claude Messages API response:

```text
bash_code_execution_tool_result      (a block in response.content)
  bash_code_execution_result         (block.content)
    bash_code_execution_output       (items in block.content.content, each with file_id)
```

The outer content block wraps a result, and that result holds the output items that carry `file_id`. All three names mention Bash even though the request asked for an `xlsx` file, because the code execution tool runs the Skill's code through its Bash sub-tool. In the Python SDK, the developer should match the two outer types and then read `file_id` from each item in `block.content.content`. The Files API downloads the spreadsheet from that ID.